A game studio's tool feeds an entire 400K-token script to Claude to check story continuity. The developer picked Claude Haiku 4.5, and the script does not fit. That model is the one exception among the current recommended models on the Claude API: its context window is 200K tokens and its max output is 64K tokens. Every other current model has 1M tokens of context and 128K of output, so a job needing more than 200K in or 64K out requires a different one, such as `claude-haiku-5-5`, `claude-sonnet-5-6` or `claude-opus-5-6`.

The Models API can select candidates by size at runtime. With a Python SDK `client`, she iterates the list directly, without `.data`:

```python
[m.id for m in client.models.list()
 if (m.max_input_tokens or 0) >= 400_000]
```